Ten open workflow runs, whether working or idle, fill a Claude Managed Agents (beta) session's default allowance. If the agent tries to start an eleventh dynamic workflow run at that point, the server refuses it: nothing is created and the agent sees an error on its tool call. The total number of runs across the session's life isn't capped. Your client learns of the refusal from a `workflow_run.error` event whose `workflow_run_id` is `null` and whose `error.type` is `"max_workflow_runs_error"`.